**Q: What's GLG in the Claude marketplace?**

GLG is a plugin listed in the Claude marketplace at claude.com/marketplace/plugins/glg, where it carries the tagline "Expert intelligence, instantly in your workflow." Its listing describes it as a way to get instant access to the world's largest expert network directly in Claude. That ranking as the world's largest is the listing's own claim about GLG's network. The page offers an "Add to Claude" link, and it describes the plugin's content as expert transcripts and material from the user's own research calls, reached through 13 tools such as Search Experts, Search Library and My Calls.